Sometimes a developer wants to pick the exact block that Claude API prompt caching marks, rather than accept the last cacheable one that a top-level setting selects automatically. Writing `cache_control` on the chosen content block gives that fine-grained control. Per-block placement is known as manual cache control. The two placements compare as follows in TypeScript arguments to `client.messages.create`:

```typescript
// automatic: on the request
cache_control: { type: "ephemeral" },

// manual: on a particular block
system: [{ type: "text", text: "...", cache_control: { type: "ephemeral" } }],
```